**Code review: configuring Anthropic's Email Agent Demo for Gmail**

*Submitted change:* a developer set up the Email Agent Demo, the sample email client powered by Claude and the Claude Code SDK. They created the environment file with `cp .env.example .env`, filled it in as shown below, and proposed hosting the app on a shared server so the whole team could use it.

```env
ANTHROPIC_API_KEY=your-anthropic-api-key
EMAIL_USER=your-email@gmail.com
EMAIL_PASSWORD=my-regular-google-password
IMAP_HOST=imap.gmail.com
```

**Comment 1: file creation is correct.** Copying `.env.example` to `.env` is the intended step, and both the Anthropic API key and the email credentials belong in that file.

**Comment 2: wrong password type.** For Gmail, `EMAIL_PASSWORD` takes the 16-character App Password, not the regular account password.

**Comment 3: a variable is missing.** The Gmail configuration sets five variables, and `IMAP_PORT` is absent here. The complete version reads:

```env
ANTHROPIC_API_KEY=your-anthropic-api-key
EMAIL_USER=your-email@gmail.com
EMAIL_PASSWORD=your-16-char-app-password  # NOT your regular password!
IMAP_HOST=imap.gmail.com
IMAP_PORT=993
```

**Comment 4 (blocking): do not host this on a shared server.** The demo should only run locally on a personal machine. The email credentials in `.env` are stored as plain text. The app also has no authentication and no multi-user support, and it is not designed for production security standards. A teammate who wants to try it should run a separate copy on their own machine.